**Q: I maintain a monorepo. A colleague told me the claude-md-improver skill's top-level CLAUDE.md template has a table of packages and a place for patterns shared across them. Did they get that right?**

They did. The Monorepo Root template in the claude-md-improver skill, from the claude-md-management plugin in Anthropic's claude-plugins-official repository, opens with the monorepo name and description. A Packages table follows, with package, description and path columns, then a Commands table, and finally a Cross-Package Patterns section for shared patterns and generation or sync patterns.

```markdown
# <Monorepo Name>

<Description>

## Packages

| Package | Description | Path |
|---|---|---|
| `<name>` | <purpose> | `<path>` |

## Commands

| Command | Description |
|---|---|
| `<command>` | <description> |

## Cross-Package Patterns

- <shared pattern>
- <generation/sync pattern>
```